Branding a Zoom webinar with wallpaper and virtual backgrounds draws on several granular OAuth scopes, which the Zoom plugin for Claude records in its scopes reference in anthropics/knowledge-work-plugins. Each operation below is listed with the base scope shown plus an `:admin` variant and a `:master` variant. Setting the default virtual background uses the `update` action, while uploads use `write`.

```
Upload wallpaper                 webinar:write:branding_wallpaper
Delete wallpaper                 webinar:delete:branding_wallpaper
Upload virtual background        webinar:write:branding_virtual_background
Set default virtual background   webinar:update:branding_virtual_background
Get session branding             webinar:read:branding
```